Dmitri started a long Claude Code job from his shell twenty minutes ago, and the terminal has shown nothing since. He assumes the process has hung and is about to kill it.

The job may be working normally. He launched it with `claude -p` and a `/goal`, the command that keeps Claude working across turns until a completion condition is met. With the default text output, Claude's final response prints when the loop ends, so a goal that runs many turns can look stuck.

To watch progress, Dmitri adds `--output-format stream-json --verbose`, which emits each message as the loop runs:

```bash
claude -p "/goal CHANGELOG.md has an entry for every PR merged this week" --permission-mode auto --output-format stream-json --verbose
```

The `--permission-mode auto` flag turns on auto mode so that Claude can edit files.